**`events/poll`: poll-based delivery in MCP Events**

`events/poll` is the request that a client SDK repeats to fetch events in the Model Context Protocol (MCP) Events extension (SEP-3415, Final, created 2026-10-05). The SDK sends the event name, subscription arguments and cursor, at the interval the server recommends in `nextPollMs`:

```text
request:  events/poll {name, arguments, cursor}
response: {events[], cursor, truncated, hasMore, nextPollMs}
```

This is a protocol-level operation and not an LLM tool call. The LLM is invoked only when `events[]` comes back non-empty.